A CI debugging bot on Claude Opus 5.6 investigates with read-only tools, then receives a patch-writing tool. It resends the entire history with the longer tool list and gets a 400.

The bot uses message threads (Messages API beta, header `message-threads-2026-08-12`), where changing `system` or `tools` means creating a new thread. On Claude Opus 5.6 that change invalidates earlier `thinking` and `redacted_thinking` blocks. The same applies to Claude Fable 5.2 and 5.1, Claude Mythos 5.2 and 5.1, Claude Opus 5.5, Claude Sonnet 5.6 and 5.5, and Claude Haiku 5.5. Leaving out every such block avoids the possible 400. This Python filters the bot's own history, stored as dictionaries:

```python
for message in history:
    if isinstance(message["content"], list):
        message["content"] = [
            block for block in message["content"]
            if block["type"] not in ("thinking", "redacted_thinking")
        ]
```

The cost is that the model answers without that earlier reasoning.